`mcpServersDelivery` is an option of the Claude Agent SDK for TypeScript that controls how `mcpServers`, the MCP (Model Context Protocol) server configuration, reaches Claude Code. With `'initialize'`, the SDK sends it in the initialize request instead of on Claude Code's command line. Version 0.3.333 made `'initialize'` the default, which was a breaking change. An app that starts its own Claude Code older than 2.1.326 with stdio, HTTP or SSE servers must update Claude Code or choose `'argv'`:

```ts
mcpServersDelivery: 'argv'
```